**"We'll sort out the rate afterward"**

Tax season is close, and the engineering manager for a bookkeeping app wants her receipt-categorizing feature live this week. Her company already has a discount. Her plan is to subscribe today, push a backlog of receipts through Claude over the weekend, and ask on Monday for the discount to be applied to that work.

With Claude Models on Google Cloud (Anthropic managed), that order doesn't work, because discounts can't be applied to past usage. Whatever the weekend backlog consumes would already be past usage by Monday.

The conversation has to come first. A customer with an existing discount should contact their account representative, at either Anthropic or Google Cloud, before beginning any of the setup steps, including the Google Cloud Marketplace subscription that opens the process.